**Q: Why does the TRES balance report list tokens as "Untracked"?**

A: In the report from the `tres-asset-balance-validation` skill, part of the TRES Finance plugin for Claude Code, the blue Untracked badge marks an asset that DeBank shows but TRES does not track. According to the skill, DeBank's `all_token_list` covers all chains. If a wallet holds tokens on a chain that has not been configured in TRES Finance, DeBank still returns them, and they appear as Untracked. Small dust amounts are the other cause the skill names. The opposite case, an asset that is in TRES but not found in DeBank, gets the grey Missing badge instead.